**Q: We repeat the same creative process on every project. Does fal Agent have a way to automate that so we aren't starting over each time?**

fal lists this under "Build creative workflows" in its Claude Marketplace entry. With fal Agent, the creative agent that is powered by Claude and built on the fal generative media platform, you can automate creative tasks that involve multiple steps. The building blocks are what fal calls reusable skills, which can be applied again instead of serving a single job. fal describes the range of these workflows as running "from initial concepts to finished assets," so the automation spans the early idea stage through the final output.